**Wait answer and late result, side by side**

A wait call is Claude's call to the `wait` tool, and a late result is output for an async call answered earlier as `running`. On the Claude API, a single `user` message can hold both:

```json
{
  "role": "user",
  "content": [
    { "type": "tool_result", "tool_use_id": "toolu_02", "content": "A result arrived." },
    { "type": "tool_result", "tool_use_id": "toolu_01", "content": "227 passed, 1 failed: test_login" }
  ]
}
```

The general rule is that a late result joins the message answering the last response's tool calls. A response with a server tool call or MCP connector call that has no result yet is handled separately.